**The `match` argument for GitHub Actions rules (Claude Admin API)**

`match`, passed to `client.beta.organization.federation.rules.create()` in Python, says which tokens a workload identity federation rule accepts. For GitHub Actions, fill it with four claims: `repository_id`, `repository_owner_id`, `ref` and `event_name`. Avoid `subject_prefix`, because GitHub writes the subject (`sub`) in several formats. `event_name` must stay, as outsiders can start some other events on main. The main branch also needs protection, since every job started by a push to it matches.

```python
match={"audience": "https://api.anthropic.com",
       "claims": {"repository_id": "<repo-id>", "repository_owner_id": "<owner-id>",
                  "ref": "refs/heads/main", "event_name": "push"}}
```